**Client-owned subscription state in the MCP Events extension**

Client-owned subscription state is a design rule of SEP-3415, the Model Context Protocol (MCP) Events extension proposal (created 2026-10-05, status Final). In poll, push and webhook delivery alike, the client holds all subscription state in its own subscription registry, and no method exists for listing subscriptions on the server. Server-side state can be rebuilt at any time: for webhook mode the client repeats the idempotent `events/subscribe` call, and for poll or push it resumes with its stored cursors, the opaque server-defined positions that mark where delivery left off.